Checking the test runner for a car-maintenance lookup bot on the Claude API, a developer notices several little faults. Results have no field showing whether a run completed. The sampled cases change between runs, "5,000 miles" fails against "5000 miles", and the current prompt always appears first in side-by-side comparisons. He starts drafting tickets.

In an audit of a Claude API eval, a finding that needs only a small change is one to fix and not just flag. Four such changes match his list: add a `status` field, pin a seed, normalise values before comparing them, and randomise A/B. Re-drawing a train/test split is another change of this size. He makes the edits and still reports each finding with its file or function, what he observed and why it might matter.